**Vaults hold more than MCP logins**

It would be easy to assume that secret storage in Claude Managed Agents (beta) only serves MCP authentication. A second use exists: having a secret substituted into outbound requests at the point of egress, as they leave. The developer keeps such a secret in a vault, the credential store that Anthropic manages, and lists the vault in a session's `vault_ids`. The credential kind with this substitution behavior is named `environment_variable`.